After a configuration cleanup, a DevOps contractor needs to work out which rule is letting a nightly build job trade its identity token for Anthropic API credentials, and which account the job is asking to be.

The answer sits in the Claude Compliance API. Each `platform_federated_authentication` activity from `GET /v1/compliance/activities` can include an `event_data` object with three useful identifiers. `federation_rule_id` gives the federation rule that matched the request and looks like "fdrl_01HXZ4J2N8K5P7R9T3V6W1Y4M0". `issuer_id` gives the registered identity issuer for the request, such as "fdis_01HXZ4H5M3K8P1R7T9V2W6Y4N0". `requested_service_account_id` gives the service account the caller asked to authenticate as, for example "svac_01HXZ4...".

All three fields are optional and may be null, and so is `event_data` itself, so the contractor's script has to check for presence before reading them.